Students at a tutoring service often paste a link into the chat and ask for a summary of the article. Rosa, the developer, wants to verify before launch that her agent is permitted to open links typed this way.

She can read the answer in the agent object returned by the Managed Agents Create Agent endpoint, `POST /v1/agents`, which is in beta and requires `anthropic-beta: managed-agents-2026-04-01`. Inside the `agent_toolset_20260401` toolset, the `web_fetch` config has `url_sources`, and its member `user_input` controls whether URLs in the text of user messages may be fetched. If `user_input` was never set, it comes back as null, and null allows those URLs. A null `url_sources` also allows them, because it allows every source.

Links that arrive through tool results are governed by the sibling members `client_tool_results` and `server_tool_results`, not by `user_input`.